Anthropic's article "Building AI agents for financial services" stated on October 30, 2025 that financial institutions caught only about 2% of global financial crime, and gave this as the reason agent-based pattern spotting matters. On staffing, it cited a McKinsey finding: a single team member can effectively supervise more than 20 AI agents in financial crime-detection workflows.